# Grouped Rows in Connector Usage Analytics

Get Connector Usage (`GET /v1/organizations/analytics/connectors`) is a beta endpoint of the Claude API that reports per-connector usage for an organization. It is available to organizations on a Claude Enterprise plan and requires an API key with the `read:analytics` scope. The `group_by[]` query parameter breaks results out by a dimension, and this endpoint supports three: `product`, `rbac_group_id` and `user_id`.

Each dimension has a matching optional field on the response row, and the field appears only when the request grouped by that dimension.

**`product`** names the product that produced the row's activity. A request with `group_by[]=product` returns it, and a request without that grouping does not.

**`user_id`** identifies a member. Its value is a tagged identifier, meaning an id that starts with a type prefix, for example `user_...`. It is present only under `group_by[]=user_id`.

**`rbac_group_id`** identifies an RBAC (role-based access control) group. It is also tagged, in the form `rbac_group_...`, and it matches the spelling used by the spend-limits API. Rows carry it only under `group_by[]=rbac_group_id`.

A fourth field, **`rbac_group_name`**, is a companion to the group id and is not a grouping dimension of its own. It holds the group's resolved display name and is returned alongside `rbac_group_id` when name resolution is available. The name can be null in two cases: the group has been deleted, or its name could not be resolved. The id remains the stable key in both cases, so a report should identify groups by `rbac_group_id` and use `rbac_group_name` as the label that people read.